YouTube Analytics - Automations.app is a plugin listed in the Claude marketplace. According to its listing, it analyzes YouTube Studio and authorized channel reports. The stated goal of that analysis is to find what is driving four measures of a channel's performance: reach, watch time, retention and subscribers. The channel reports it works from are described as authorized ones.